**Q: New to deployment here. People talking about hosting a Python Claude Agent SDK agent say "process" one minute and "container" the next. Are those the same thing?**

They are related but distinct. A process is one running Python interpreter with the Claude Agent SDK loaded, and it is the thing that talks to the Anthropic API. A container is that process packaged together with its filesystem. The filesystem holds your agent code, the SDK, Node, and a place for sessions to live. A session is a third term worth keeping separate: it is one conversation that the SDK writes to disk. When you deploy to Docker, Modal or Kubernetes, the container is the unit you ship, and the process runs inside it.